Spreadsheet formulas generated by a budgeting tool built on Claude Sonnet 4.6 are usually right, but now and then a range is off by one row and users notice wrong totals. The developer has been reading outputs by hand before release.

A self-check instruction hands part of that review to the model. Anthropic's guidance for current Claude models is to append a line like "Before you finish, verify your answer against [test criteria]," with the bracket replaced by real criteria. This catches errors reliably, and it is especially effective for coding and math.

```text
Before you finish, verify your answer against the sample sheet: the formula must cover every data row and return 1,250.
```

One model is an exception. Claude Opus 5 verifies its work well unprompted, and such instructions should be removed there because they can cause over-verification, adding tokens and latency.